When a player in a strategy game unlocks shipbuilding, the game's advisor gains a new action. The developer pushes it onto the tool list as an ordinary entry, and the advisor loses the reasoning behind its earlier plans.

The advisor runs on a Claude API model with preserved thinking (Claude Fable 5.1 is one), where each `thinking` block is valid only if the compared prefix, the system prompt, tools and messages before it, still matches. A regular, non-deferred tool must never be appended to `tools` mid-conversation.

Appending the same tool with `defer_loading: true` is safe. A deferred tool that nothing has referenced yet sits outside the compared prefix, so adding it leaves earlier thinking valid. To surface it, send a `tool_addition` block in a `role: "system"` message appended after a user message, under the beta `mid-conversation-tool-changes-2026-07-01`.